**Connecting Claude to databases, files and other systems**

An application built on the Claude API often depends on information held elsewhere: a database, a set of files, a project management system. Claude has no way to look into these on its own. To give it that access, a developer writes a function, explains its purpose and its inputs, and exposes it to Claude, which then chooses the moments to call it. A function exposed this way is called a tool, and it can supply either external data or an action.